**When Claude stops checking a pull request in Claude Code**

A `/ship` or `/steward` watch, in which Claude follows up on a pull request from your Claude Code session, can reach a point where Claude no longer checks it. Leave the session idle and the watch is over within an hour. Getting it running again takes the command printed in the notice, such as `/steward 41`, and if the notice says `Fix that first`, the error above it needs fixing beforehand. You can recognize this notice by the words `has stalled`.